**Q: On my company's Claude Team plan, I can't find "Skip all approvals" in Cowork, and a friend on an Enterprise plan has no approval picker whatsoever. Is something broken?**

Both situations match how these plans work. On Claude Team and Enterprise plans, an admin decides which Cowork approval modes members get, meaning the settings for when Claude asks before acting.

**Automatically approve** shows up unless it's off for the organization. **Skip all approvals** works the other way around and appears only after an admin allows it, which would explain your missing option. When neither of the two is available, the picker doesn't appear at all, which fits what your friend sees. Skip all approvals lets Claude proceed without pausing even for unsafe actions and can put data at risk.